Claude for Government offers existing customers a path to its desktop application. They can move to the application and bring their conversation history with them by using an in-app import. For rollout, Anthropic states that the application deploys through standard agency MDM platforms, the mobile device management systems that agencies use to manage their devices.